**Claude Code used to show a tool failure whenever `git grep` found nothing, even though nothing had gone wrong. Was that ever sorted out?**

Yes. Claude Code 2.1.144 (May 19, 2026) cut down on spurious tool errors during search in two ways.

First, a "no matches" result, meaning exit code 1, stopped being reported as a command failure when it came from `egrep`, `fgrep`, `git grep` or `git diff`.

Second, viewing a file with `head` or `tail` began to satisfy the read-before-edit check, the check that a file has been read before it gets edited. If empty searches with those four commands still show up as failures for you, run `claude --version` and see whether you're on a release older than 2.1.144.